Pre-installed libraries are the only libraries available to code run by the Claude API's code execution tool. Every operation takes place in a secure, sandboxed container, and that container has no internet access. As a result, Claude cannot download a package at runtime to fill a gap. Scripts that Claude writes and runs there have to be built from what the container already holds.